Priya manages a bike rental shop and keeps her fleet list in a messy sheet: frame sizes in one column, repair notes mixed into another. She wants it set up properly, with clean columns, before she builds anything on top of it.

With the Softr connector for Claude, she can hand that setup to Claude. Softr is an AI app builder, and on the database side the connector lets Claude create tables and the fields to match a project, then structure and import records into them. Priya could describe her bikes, rentals and repairs, and Claude would create matching tables and fields and import her records. Claude can also browse data sources she has already connected to Softr, so it can see what exists before adding more.